**Permissions of a gcloud or IAM Identity Center sign-in on an SSH host**

A gcloud sign-in or an IAM Identity Center sign-in kept on a Linux or macOS SSH host can serve Claude Code in SSH remote sessions of Claude Desktop on third-party (3P) 20.12914.0 or later. The same credentials are available to commands that Claude runs on that host. A gcloud sign-in carries all of the user's Google Cloud permissions. An IAM Identity Center sign-in gives access to every AWS account and role assigned to the user, not only to the role named in the profile.